Minutes before publishing a new landing page for a yoga studio, Maryam Chowdhury wonders whether the HTML she just wrote is in good shape for search engines. She has no time for a long review and wants a fast grade she can act on.

The SearchFit SEO plugin for Claude Code has a command for this:

```
/seo-check
```

It gives a quick scored SEO (search engine optimization) evaluation of any HTML page. Two features fit Maryam's situation: the check is quick, and the result comes as a score, so she gets a measure of how the page stands. When she later wants a report, the same plugin includes an SEO Auditor agent that produces scored audit reports.